**Briefing: the buy list produced by inventory-planner**

In Anthropic's small-business plugin, the inventory-planner skill reports its reorder recommendations as a buy list.

*Order of presentation.* The list opens with two figures: the total dollar amount and the count of items about to stock out. Four groups follow in sequence: order now, order soon, slow movers, and anything with too little history to judge.

*Content of each line.* Every line shows the numbers that produced it, namely velocity (units sold per day), days of cover (how long current stock lasts), lead time, quantity and cost. The skill's stated reason is that "an owner who can see the reasoning approves in a minute; one who cannot rebuilds the whole thing by hand."

*Format.* Claude is told to render the list as an HTML artifact in the plugin's house artifact style, defined in `../../shared/artifact-style.md`. The artifact has these elements:

- a stockout table sorted by stockout date, with mono tabular-nums numerals
- urgency status pills reading order now, order soon, fine, or past the point of no return
- a reorder panel with quantities and dollar totals
- a slow-movers section showing the cash tied up in those items

The chat summary is kept as well. The artifact gives the full picture, but it is not the only one the owner receives.

*Two restrictions.* Claude must not recommend reordering a zero-velocity item, since no sales means the owner should stop buying it. Claude must also not report units without dollars, because the owner thinks in cash.